**`page` and `next_page` in List Skill Versions**

`page` is an optional string query parameter of List Skill Versions, the Claude API's beta endpoint `GET /v1/skills/{skill_id}/versions`. It takes the `next_page` token that the previous response returned and fetches the page after it. A `next_page` value of `null` signals that no more results are available.

```bash
curl "https://api.anthropic.com/v1/skills/$SKILL_ID/versions?page=$NEXT_PAGE" \
    -H 'anthropic-version: 2026-10-21' \
    -H "Authorization: Bearer $ANTHROPIC_API_KEY"
```

Here the shell variable `NEXT_PAGE` holds the token from the earlier response.